Creating a lesson, tiering a lesson and preparing a teacher to teach one each have a dedicated skill in Anthropic's anthropics/k12-teacher-skills repository. Lesson creation goes to `k12-lesson-plan-creation`, and that skill supplies its own exit ticket. Tiering goes to `k12-lesson-differentiation`, and teacher preparation goes to `k12-lesson-prep`. All three tasks are explicitly outside the scope of the fourth skill, which produces a 1–3 item formative math check with a teacher guide and is named `k12-check-for-understanding`.